Dev is porting a video support desk from WinForms to WPF, and a teammate keeps a C++ version alive. While moving the code that updates the screen during a call, he wonders whether the threading check from his old forms carries over.

It does not, because each framework in a Zoom Video SDK Windows app has its own mechanism for UI threading. The Zoom plugin's UI Integration Guide for Zoom Video SDK Windows lists them:

- **Win32 (C++):** the Win32 message loop
- **WinForms (C#):** `InvokeRequired`
- **WPF (C#):** `Dispatcher`

Dev's WinForms code relies on `InvokeRequired`, so the WPF port handles UI threading with `Dispatcher` instead. His teammate's Win32 version uses neither of those and works through the message loop. The two C# apps share the need for a C++/CLI wrapper around the native SDK, yet they differ on this point.